**How long does a manual Claude Tag change last before my Terraform value comes back?**

*Example: Terraform switches Claude off for a channel, then a colleague switches it on in claude.ai. Does it revert after a while?*

With Claude Tag read-only mode off, your colleague's change stays in effect until your pipeline sets that value again. The pipeline is the Terraform configuration or scripts that call the Claude Tag API (beta, for Claude Enterprise organizations only). Claude therefore remains on in that channel until Terraform next sets it to off. Read-only mode is the organization setting that limits manual changes in claude.ai and Slack; had it been on, claude.ai would have refused your colleague's change.